**Q: A new Slack channel needs Claude to have the same repos and connectors as another one. Is there a reusable way to grant that, and can I do it from code?**

That is what Bundles in Claude Tag are for. Claude Tag is Claude working as a teammate in Slack, and a Bundle is a named set of access, such as connectors and repositories, that Claude can use in a channel or workspace.

With `write:claude_tag`, an Enterprise Admin API key can use the Claude Tag API to set up the channel and attach a Bundle. The scope also removes channels, detaches Bundles, changes settings, and edits a Bundle's instructions, repositories, plugins, credentials, and domains. To view existing Bundles and Slack settings first, add `read:claude_tag`.